While testing his Model Context Protocol (MCP) server for Claude, Darius grants access to one folder of game assets. He then requests a file from a different folder, expecting a refusal, and his tool opens it without complaint. He suspects a bug in the library.

Nothing is wrong with the library. The granted folder is an MCP root, meaning a file or folder on the local machine that the server is allowed to access, and the MCP SDK does not automatically enforce root restrictions. Enforcement is the job of the server's developer. Darius needs to write the check himself, typically as a helper function like `is_path_allowed()` that tests whether a requested path falls within one of the approved roots. He then calls that helper in every tool that accesses files or directories, ahead of the actual file operation.